Priya manages test automation for a logistics company. She tried a monthly demo meeting so people could show how they use Claude Code, but volunteers dreaded making slides and the calendar slot kept getting cancelled.

A weekly show-and-tell thread suits her better. It is one of the patterns in the Claude Code champion kit, Anthropic's guide for people who encourage Claude Code use on their teams. Every Friday, Priya posts a single question: "What did Claude help you with this week?" Colleagues reply with a screenshot or a short description, which is enough. Nobody has to prepare, build slides or attend a meeting. By the kit's estimate, running the thread costs Priya about two minutes per week.